A service account and a federation rule are the two objects created in the Claude Console once the GitHub Actions issuer has been registered for Claude Code Action's Workload Identity Federation. The service account is made under Settings → Service accounts, added to the workspace it should act in, and has an ID of the form `svac_...`. The federation rule, whose ID looks like `fdrl_...`, targets that account and is matched to the repository's OIDC claims, for example a subject prefix of `repo:your-org/your-repo:`. Both IDs should be noted.